Marisa runs IT for an engineering firm with 400 staff and has been asked to give everyone Claude models through the company's AWS account. Before she touches a setting, two questions decide her path in Claude Desktop on 3P with Amazon Bedrock. Do her users already work with AWS? And does she need CloudTrail to show which individual made each request?

Her answers point to one of five options. A bearer token is a shared key with no per-user CloudTrail identity. In-app AWS sign-in and a named profile both give per-user identity; the first needs no AWS tooling, and the second suits people who already use the AWS CLI. Identity provider sign-in fits an organization with an authenticating proxy in front of Amazon Bedrock. An organization that already operates an LLM gateway uses the gateway provider instead of Amazon Bedrock.